**Who decides on lower-confidence legal sources**

Accepting a weaker source for a legal rule is a lawyer's decision. If the configured research tool turns up little or nothing on a point the vendor review memo depends on (whether a limitation clause is enforceable, how far an indemnity reaches, or a governing-law choice), Claude is meant to say what the search found and go no further. Quietly patching the hole with web results or recalled model knowledge is not allowed without asking first. The claude-for-legal `vendor-agreement-review` skill, published by Anthropic, calls this rule "No silent supplement."